A project manager at a game studio asks the infrastructure lead a simple question: when was this Bundle attached to Slack, and what else can Terraform report about the attachment? The lead reads it with the `anthropic_beta_claude_tag_bundle_target` data source from the Anthropic Terraform provider, which describes one Bundle attached to one Slack channel or one Slack workspace.

The data source has five read-only attributes, and all of them are Strings: `created_at`, `id`, `slack_channel_id`, `slack_workspace_id` and `type`. The answer to the manager's first question is `created_at`, the time the Bundle was attached. The `id` is the Bundle Target's identifier, starting with `btgt_`.

```hcl
data "anthropic_beta_claude_tag_bundle_target" "qa" {
  bundle_id = "capp_..."
  target_id = "btgt_..."
}

output "attached_at" {
  value = data.anthropic_beta_claude_tag_bundle_target.qa.created_at
}
```